**The link is right there in my lookup tool's result, yet web fetch says `url_not_in_prior_context`. Bug?**

Probably not. On the Claude API's web fetch tool, that error code has two causes. The obvious one is that the URL never appeared earlier in the conversation. The second is that it appeared only in sources excluded by `url_sources`, the optional parameter that limits where fetchable URLs may come from.

Check your tool definition for something like this:

```json
{
  "type": "web_fetch_20260318",
  "name": "web_fetch",
  "url_sources": {
    "client_tool_results": { "type": "none" }
  }
}
```

With that setting, a link returned only by a client-side tool is not fetchable. Either relax the setting or have the URL also appear in a source that is still allowed, such as a user message.